**What layout should the material contracts schedule follow? Is there one fixed format in the claude-for-legal skill?**

The draft agreement sets it. Anthropic's material-contract-schedule skill says disclosure schedules are usually a numbered list or a table, sometimes with sub-parts by contract type, and tells Claude to match the other schedules in the draft agreement. Its template has sub-parts that follow the structure of the agreement's definition, and entries give the title, date, parties and a VDR path to the underlying document:

```markdown
## Schedule 3.[X] — Material Contracts

The following are the Material Contracts as of the date hereof:

### (a) Customer Contracts

1. [Agreement Title], dated [date], between [Target] and [Counterparty].
   [Brief description if the format calls for it.]
   [VDR: path]

2. [...]

### (b) Supplier Contracts

[...]

### (c) Real Property

[...]

[etc. — sub-parts per the agreement's definition structure]
```